**`waypoints/04_protocol_operations.md` and `waypoints/02_protocol_draft.md`**

`waypoints/04_protocol_operations.md` is a new file created by Step 4 of the clinical-trial-protocol skill in Anthropic's life-sciences repository. It holds Sections 8-11 of the clinical study protocol, the operational, assessment and statistical sections. The same step also writes to `waypoints/02_protocol_draft.md`, the file into which all protocol sections are concatenated, so it contains the earlier sections along with the ones that Step 4 adds.